The practice-setting question in the `cold-start-interview` skill, part of the product-legal plugin in Anthropic's anthropics/claude-for-legal repository, feeds the escalation matrix that every skill in the plugin uses. That matrix describes where an issue goes when it needs someone else's judgment. An in-house user is asked about routing to the GC (general counsel). For a solo practitioner, "escalate" is mapped to "consult outside counsel." In a clinic, issues route to a supervising attorney.